A hiring manager, Hadiza Kovacs, nods along when colleagues say she is ignoring the base rate, meaning how common something is in the first place. She wonders what she would actually walk away with if she asked Claude for help.

A Claude Academy example on Bayesian reasoning shows the result. Claude built an interactive base rate explorer, a simulator for adjusting base rates, test accuracy and specificity while watching true positives shift against false positives. It also produced a one-page concept map. From the user's uploaded hiring data it created a downloadable file, signal-audit-workbook.xlsx, with three tabs: the pipeline with base rates at each stage, a signal audit of which interview criteria predict success, and a decision framework for judging any screening criterion. Hadiza can ask for the same set and attach her own export.